# What counts as "assisted" code in Claude Code contribution metrics

Contribution metrics, which Anthropic added to Claude Code in public beta on January 29, 2026, separate engineering output into work done with Claude Code assistance and work done without it. The separation rests on matching two records: activity in Claude Code sessions, and the commits and pull requests (PRs) in GitHub. Anthropic describes the calculation as conservative. Code is counted as assisted only where Anthropic has high confidence that Claude Code was involved.

Through the GitHub integration, the feature reports three things. It tracks pull requests merged, covering PRs created with and without Claude Code's help. It shows code committed, measured in lines of code committed to the organization's repositories and again covering both cases. It also provides contribution data for each user, which a team can read to identify patterns of adoption.

Anthropic attached a caution to the first of these measures. In its words, "pull requests alone are an incomplete measure of developer velocity." The company nonetheless said it had found PRs to be a close proxy, meaning a stand-in measure, for the outcomes that engineering teams care about: shipping features, fixing bugs and delighting users faster.

The announcement also gave an example of an assisted share from inside the company. Anthropic reported that, as of January 29, 2026, 70–90% of code across its teams was being written with Claude Code assistance.